**Why a Managed Agents custom tool description should say what it changes**

When you write the `description` of a custom tool for Claude Managed Agents, which your own application will execute, spell out what a call modifies. "Manage calendar events" leaves that open, while the line below states it. The wording matters because one of the three permission policies depends on the tool's `name` and `description`. That policy is `auto`, set through the tool's `permission_policy` field.

```json
"name": "delete_calendar_event",
"description": "Delete an event from the calendar.",
"permission_policy": { "type": "auto" }
```